When an identity provider (IdP), an MCP client, and an authorization server are implemented independently and then tested together through the Enterprise-Managed Authorization ID-JAG exchange, the exercise can reveal gaps in IdP capabilities, workarounds, and material for conformance scenarios. Findings from end-to-end pairings like this, across the ext-auth extensions at github.com/modelcontextprotocol/ext-auth, go to the Model Context Protocol's Authorization Interest Group as extension interoperability reports.